**Q: We're an engineering team whose repos aren't on github.com. We run our own GitHub Enterprise Server. Does that rule out Claude Code cloud sessions for us?**

It depends on your plan. Claude Code cloud sessions, the sessions that run on cloud infrastructure, support self-hosted GitHub Enterprise Server instances for Team and Enterprise plans. That support matters because cloning a repository in an Anthropic-hosted environment and creating pull requests both require GitHub. Check access as well: Enterprise users need a seat that includes Claude Code. Where custom roles govern access, a user also needs a role with the cloud sessions permission to start sessions on Anthropic's infrastructure, which an Owner can add at **Organization settings > Roles**.